Mei, an editor at a small publisher, typed `/invite @Claude` in the Slack channel for her current book project. She then tagged Claude with a question about the latest chapter notes. The thread stayed empty, and she suspects that she worded the question badly.

In Claude Tag, which adds Claude to a team's Slack workspace as a member, the step to take when an invited and tagged Claude stays silent involves another person. Mei should find whoever manages Claude Tag for that channel and ask them to turn Claude on for it. Once they have, she tags Claude again with a short question about the channel's recent work. She will know that it is working when Claude replies in the channel with an answer that draws on something already posted there.